Reviewing a Java service for a language-exchange tutor, a developer sees cache misses whenever the code forces a grammar-drill tool or lowers effort for small talk. She assumes that the earlier thinking blocks have gone bad as well and that resending them will produce a 400 error.

On Claude models with preserved thinking, these are two separate effects. Changing `tool_choice` (`toolChoice` in Java and PHP, `ToolChoice` in C# and Go) invalidates the messages level of the prompt cache, and changing the effort level can invalidate the cache too. Neither change invalidates thinking blocks, so the service can keep sending them back.

The changes that do invalidate later thinking blocks, and can lead to the 400 error, are edits to the tools, the system prompt or an earlier message.